# Code review: session state handlers for Managed Agents (Python)

The submitted Python code consumes parsed events from the Claude Managed Agents stream (`GET /v1/sessions/{session_id}/events/stream`, beta header `managed-agents-2026-04-01`). The handler names and the `state` object are the application's own.

```python
def on_session_deleted(state, event):
    state.reconnect_stream()

def on_session_updated(state, changed_fields):
    state.config = changed_fields

def on_thread_rescheduled(state, thread):
    state.mark_failed(thread)

def on_event_delta(state, event):
    delta = event["delta"]
    state.draft[delta["index"]] = delta["content"]
```

**`on_session_deleted`: remove the reconnect.** A `session.deleted` event terminates any active event stream, and the session emits nothing afterward. Record its `processed_at`, the date-time of the deletion, and stop listening.

**`on_session_updated`: merge, do not replace.** `BetaManagedAgentsSessionUpdatedEvent` fires when an UpdateSession request changed at least one field, and it contains only the fields that changed. A missing field simply was not part of the update, so this assignment discards valid settings. Use `state.config.update(changed_fields)`. The interface should also say that the new configuration applies from the next turn.

**`on_thread_rescheduled`: this is not a failure.** The rescheduled status means the thread hit a transient error and is retrying automatically. Of the four thread statuses (running, idle, terminated, rescheduled), terminated is the one that says no further input will be accepted. Each status event goes to the thread's own stream, and those of child threads are cross-posted to the primary stream, so expect the status in both places.

**`on_event_delta`: two bugs.** These preview fragments arrive on connections that set `event_deltas[]`. First, `index` is optional, so `delta["index"]` can raise `KeyError`. Second, `content` in a `content_delta` is a partial text block. Insert it only when the index is new, and append it to the existing entry otherwise. The current code overwrites earlier text.